**New admin here. If I put a default permission mode in managed settings, does that stop developers from skipping permission checks in Claude Code?**

It doesn't. The managed `permissions.defaultMode` key supplies only a default. A developer can pick another mode with `--permission-mode`, launch with `--dangerously-skip-permissions`, or press `Shift+Tab` during a session.

To narrow the options, deploy a key that blocks one mode. For example, `permissions.disableBypassPermissionsMode` turns off `bypassPermissions` mode when you put it in `managed-settings.json`:

```json
{
  "permissions": {
    "disableBypassPermissionsMode": "disable"
  }
}
```

You can use both together: `permissions.defaultMode` for the default, and a blocking key for the mode you want unavailable.